The Defense Access entry in the Access Tier Requirements Summary of the Anthropic Cyber Defender Program Requirements (version 1.0, effective November 16, 2026) lists seven items: Defense Access only, a separate workspace or cloud account, data retention on (if exempt, a pen test before general availability), short-lived credentials, vulnerability management, misuse logging and monitoring, and a fallback if model access is suspended. The list is a summary, and the full requirements still apply.